Adobe for Creativity, the Claude marketplace plugin that brings together Adobe Creative Cloud tools, can be used to produce polished headshots. This is the first use that its listing names. To show how a user might ask for it, the listing suggests the prompt "Use portrait refinement to edit these headshots."